Sofia runs scheduling for a theater, and her planning program moves a rehearsal only when its card is pulled with the mouse from one column to another. The contractor connecting the program to the Claude API needs the action for that gesture.

It is `left_click_drag`, an action of the Claude API beta computer toolset. The tool use block is `BetaComputerLeftClickDragToolUseBlock`, with `name: "left_click_drag"` and `toolset_name: "computer"`, and the input type is `BetaComputerLeftClickDragInput`. The action clicks and drags the cursor from `start_coordinate` to `coordinate`.

The two names give the direction. `start_coordinate` is where the drag begins, which for Sofia is the rehearsal card in Tuesday's column. `coordinate` is where the drag ends, the slot in Thursday's column. Swapping the two values would describe a drag the opposite way, so the contractor reads them in that order.